Getting the newest Claude models and features directly, being billed by Anthropic, and receiving support from Anthropic all come with one access route. A developer who values those things, or who is integrating Claude for the first time and wants every feature available, should choose the first-party Claude API. On the cloud platforms, by comparison, feature availability varies and billing is integrated with the cloud provider.